**Root ownership and mode `755` for Claude Code helper scripts**

Root ownership with mode `755` is an example of a setup that leaves a developer's account unable to modify a file or folder on macOS and Linux. Claude Code in the terminal, when managed from the Enterprise Admin Console, requires that inability for a script, for its `#!` interpreter, for files named in arguments, and for each parent folder of those files. Launching Claude Code as root prevents the script from running at all. The requirement governs both the console's **Helper script** and its **OTLP headers helper script**.